**Which Claude connector holds the finance data you need**

For general ledger detail, balances, or budget lines during close, connect Claude to NetSuite. When a variance needs a closer look at spending, the Ramp connector supplies the team's Ramp spend data. Past commentary, templates, and workbooks kept in SharePoint or OneDrive come through Microsoft 365. If finance reports from a data warehouse, actuals and budget tables are reached through Snowflake. Books kept elsewhere, whether in Xero, QuickBooks, or another system, call for browsing the full set of finance connectors.